# Pre-flight checklist for a vision call from C# to the Claude API

Run through these items before sending an image to `claude-opus-5-6` with the C# SDK.

**Client and namespaces.** Import `Anthropic` and `Anthropic.Models.Messages`, then create the client with `AnthropicClient client = new();`.

**Source type.** An image is an `ImageBlockParam`, and its `Source` depends on what you hold. Bytes you can read yourself call for `Base64ImageSource`, which embeds base64 data in the request. An address on the web calls for `UrlImageSource`. A Files API id calls for `FileImageSource`.

**Encoding, for a local file.** Read the bytes, convert them to a base64 string, and put that string in `Data`. For a PNG, set `MediaType` to `MediaType.ImagePng`.

**Request shape.** Await `client.Messages.Create` with a `MessageCreateParams` that sets `Model`, `MaxTokens` and `Messages`. The image belongs inside a `UserMessageParam`, in a content list of type `List<ContentBlockParam>`.

**The question.** Add a `TextBlockParam` to the same list.

**More than one picture.** Further `ImageBlockParam` entries can join the list, and base64 and URL sources may be mixed.

A request for one local PNG that passes every item looks like this:

```csharp
using System;
using System.Collections.Generic;
using System.IO;
using Anthropic;
using Anthropic.Models.Messages;

AnthropicClient client = new();

string imageData = Convert.ToBase64String(File.ReadAllBytes("chart.png"));

var response = await client.Messages.Create(new MessageCreateParams
{
    Model = "claude-opus-5-6",
    MaxTokens = 1024,
    Messages =
    [
        new UserMessageParam
        {
            Content = new List<ContentBlockParam>
            {
                new ImageBlockParam { Source = new Base64ImageSource { Data = imageData, MediaType = MediaType.ImagePng } },
                new TextBlockParam { Text = "Which label appears on the vertical axis?" },
            },
        },
    ],
});
```

`System.IO` supplies `File.ReadAllBytes`, and `System` supplies `Convert.ToBase64String`.